Anthropic's Verification Portal, at portal.anthropic.com, is where a company accepts the terms for Enterprise Frontier Safeguards (EFS) on Claude Platform. The current terms sit on the **Enterprise Frontier Safeguards** card and cover both the company's own use of EFS and its customers' use. Any other terms card in the portal is for separate terms. After accepting, the admin follows the EFS card's setup steps until they lead to the Claude Console.